**Q: New admin here. I'm putting together a change history for our Claude Code settings. Which events tell me when data sharing or the desktop version got toggled?**

The Claude Compliance API logs each of those organization-level switches as a pair of activity types in the feed at `GET /v1/compliance/activities`.

- Claude Code data sharing: `org_claude_code_data_sharing_enabled` when it was enabled, `org_claude_code_data_sharing_disabled` when it was disabled.
- Claude Code Desktop: `org_claude_code_desktop_enabled` when it was enabled, `org_claude_code_desktop_disabled` when it was disabled.

The direction of the change is in the type name, so a complete history needs both halves of each pair. Pass all four names in the `activity_types[]` query parameter to retrieve them together in one filtered list.